**Rate Limits API accessors in each Anthropic SDK**

The Rate Limits API, part of the Claude Admin API, appears in the SDKs as two accessors. One addresses limits configured for the organization. The other addresses workspace limits.

| Language | Organization | Workspace |
|---|---|---|
| Python | `client.organization.rate_limits` | `client.organization.workspaces.rate_limits` |
| TypeScript | `client.organization.rateLimits` | `client.organization.workspaces.rateLimits` |
| C#, Go | `client.Organization.RateLimits` | `client.Organization.Workspaces.RateLimits` |
| Java | `client.organization().rateLimits()` | `client.organization().workspaces().rateLimits()` |
| PHP | `$client->organization->rateLimits` | `$client->organization->workspaces->rateLimits` |
| Rust | `client.organization().rate_limits()` | `client.organization().workspaces().rate_limits()` |

In every row the workspace accessor is the organization accessor with a workspaces step inserted in the middle. Java and Rust write each step as a method call, and C# and Go capitalize each step.

The organization column suits code that wants organization-level limits for the Messages API and its supporting resources, which is what `/v1/organizations/rate_limits` returns. It is no route to the limits of other products such as Claude Managed Agents, because the endpoint omits them.

The workspace column suits provisioning automation. Such automation can verify that a workspace's overrides match what it expects, and it can set or clear a workspace's limits from code so that nobody has to edit them in the Claude Console.

For a headroom review, read the configured limits through the Rate Limits API and compare them with past usage taken from the Usage and Cost Analytics API.